Consider two files uploaded with the Files API on Claude Platform, one before an organization's key takes effect and one after. The earlier file stays under Anthropic's key, and the later one is encrypted with the customer's key. Message content and inline attachments follow the same rule, while backups and snapshots inherit the key. This is how customer-managed encryption keys (CMEK) treat content over time.